Amara ships one Model Context Protocol (MCP) server for audio transcription over two transports, stdio and sHTTP. Her recovery tricks for long jobs work on the sHTTP side only, and she does not want to solve the problem twice.

MCP proposal SEP-1686 (created 2025-10-20) put tasks, requests whose state and results are queried by task ID, in the data layer for this reason. The sHTTP proposals adjust stream management and retry semantics, while stdio has no equivalent extension points. Data-layer operations behave consistently on every transport. Fetching a result more than once, specifying how long it is retained and handling cleanup do not depend on how messages are delivered. With tasks, Amara's two deployments share the same semantics.

SEP-1686 preserves the experimental design from the `2025-11-25` specification; the draft specification moves tasks into the `io.modelcontextprotocol/tasks` extension (SEP-2663).